**Q: I noticed my below, at and above science worksheets all close with the same question. That's intentional, right?**

Yes. The science reference of Anthropic's `k12-lesson-differentiation` skill calls for every student worksheet, on all three tiers, to end with one reflective prompt: "What are you still wondering about?" The prompt is stored as `shared.reflect_prompt`. It also has to be named in each tier's **Worksheet tasks** line in the lesson plan, because the reference counts a printed task that the plan never mentions as a failure. You should therefore see the question on each worksheet and listed for each tier in the teacher plan.